**Logging `TaskCreate` and `TaskUpdate` in the TypeScript Agent SDK**

`TaskCreate` and `TaskUpdate` calls appear as `tool_use` blocks in assistant messages from `query()`. Printing `input.subject` for each create, and the task ID with `input.status` for each update, gives a log of todo activity. The create lines lack the assigned IDs, so the log can't match updates to creates unless you capture the IDs separately. The `env` value keeps the tools on models that lack them by default.

```typescript
import { query } from "@anthropic-ai/claude-agent-sdk";

try {
  for await (const message of query({
    prompt: "Create a static website and track progress with todos",
    options: { maxTurns: 15, permissionMode: "acceptEdits", env: { ...process.env, CLAUDE_CODE_ENABLE_TODO_TOOLS: "1" } },
  })) {
    if (message.type !== "assistant") continue;
    for (const block of message.message.content) {
      if (block.type !== "tool_use") continue;
      if (block.name === "TaskCreate") {
        const input = block.input as { subject: string };
        console.log(`+ ${input.subject}`);
      } else if (block.name === "TaskUpdate") {
        const input = block.input as { taskId?: string; id?: string; task_id?: string; status?: string };
        const taskId = input.taskId ?? input.id ?? input.task_id;
        if (taskId && input.status) console.log(`  ${taskId} -> ${input.status}`);
      }
    }
  }
} catch (error) {
  console.log(`Session ended with an error: ${error}`);
}
```